**Worked example: triaging existing scanner findings with the Claude Security plugin**

Suppose a developer on the Pro plan has a backlog of findings from the security scanners that her team already runs. She wants to know which ones are real and what to fix first. Triage, a beta feature of the Claude Security plugin for Claude Code announced on Nov 24, 2026, addresses this case.

She begins with access. The plugin runs on a paid plan, and also on the Claude API, Amazon Bedrock, Google Cloud's Agent Platform or Microsoft Foundry. Because her plan is Pro, she opens `/config` and turns on dynamic workflows, which Pro requires before the plugin is used.

Next comes the input. The plugin accepts scanner findings in the form of a SARIF file. Anthropic advises using only a list that comes from a trusted source. Her file was produced by her team's own scanners, which she trusts, so she proceeds.

The plugin checks every finding in the file. Its output is the set of findings that it judges valid, arranged in fix order, which gives her a sequence to work through.

She then goes back to the findings missing from that output. Anthropic's instruction is "Check what it rejects," so she reads through the rejected items herself instead of discarding them.

The run has a cost. Each run of triage counts toward her own usage, as would each run of attack surface analysis. Pull request review is accounted differently: it counts toward the account that owns the GitHub Actions job's credential.